Scripts, and not just markdown files, can go inside Agent Skills, and Chase Adams said that seeing this made his Rocket Money team realize it was already working that way. They wrote the idea into a document the whole team follows. In practice, a cancellation is codified and repeated by a computer; when it stops working, typically after a website change, an agent locates the failure, heals it and returns the process to code. Rocket Money calls the approach "third way engineering."